**I added `.outputConfig(Invoice.class)` to my Claude request builder in Java, and now my variable types look wrong. What am I supposed to declare?**

Passing a class to `outputConfig()` on `MessageCreateParams.builder()` switches the Claude Java SDK to its typed structured outputs path. The SDK derives a JSON schema from the class and validates that schema. From there the builder produces a `StructuredMessageCreateParams<T>`, and `client.messages().create(params)` returns a `StructuredMessage<T>`, with `T` being your class.

```java
static class Invoice {
    public String vendor;
    public boolean paid;
}

void main() throws Exception {
    AnthropicClient client = AnthropicOkHttpClient.fromEnv();

    StructuredMessageCreateParams<Invoice> params = MessageCreateParams.builder()
        .model(Model.CLAUDE_OPUS_5_6)
        .maxTokens(1024)
        .addUserMessage("Extract the invoice: Northwind Paper, settled in full.")
        .outputConfig(Invoice.class)
        .build();

    StructuredMessage<Invoice> response = client.messages().create(params);
}
```

Keep the schema class top-level or `static` nested, as `Invoice` is here.